**The `/*__EXT_APPS_BUNDLE__*/` placeholder**

`/*__EXT_APPS_BUNDLE__*/` is a marker placed in an MCP app widget's HTML in the `build-mcp-app` skill of the `mcp-server-dev` plugin. When the server starts, it replaces the marker with the contents of `@modelcontextprotocol/ext-apps/app-with-deps`, and the widget then takes the `App` class from `globalThis.ExtApps`. The skill warns against `import { App } from "https://esm.sh/..."`: the iframe's content security policy (CSP) blocks the transitive dependency fetches, and the widget renders blank.

```html
<script type="module">
/*__EXT_APPS_BUNDLE__*/
const { App } = globalThis.ExtApps;
</script>
```